`capability_access_all` and `capability_access_all_ga` are two `action` values that mark blanket grants in a Claude Enterprise custom role's permission list, as returned by the Admin API. On an `organization` resource, the first covers every product feature and the second covers every stable one, meaning any feature not labeled beta or research preview. Each appears as one unexpanded row:

```json
{
  "type": "rbac_role_permission",
  "resource": {
    "type": "organization",
    "organization_id": "12345678-1234-5678-1234-567812345678"
  },
  "action": "capability_access_all_ga"
}
```

A tally of the role's grants should count that row as everything its variant describes.